Marta, an IT lead at a logistics firm, is connecting forty engineers to Claude Code through an LLM gateway, a service on the company's infrastructure that forwards model requests to the provider. Her first plan is one shared key pasted into the team wiki. She then realizes that she couldn't tell whose usage was whose, and that one person leaving would mean a new key for everyone.

The approach for a Claude Code gateway rollout is to create a separate key for each developer at the gateway. Individual keys let Marta attribute usage to a person and offboard developers one at a time.

There is one exception. If her engineers will sign in with their company accounts instead, Marta doesn't need forty keys. She issues a single key and uses it to test the gateway.